**Any gotchas I should add to our checklist for starting the old server on Kubernetes during a self-hosted Claude Managed Agents restore?**

Two are worth writing down, and both concern this command, run from the old archive's top directory:

```bash
helm upgrade cma-server kubernetes/server/chart --namespace cma-server -f cma-server-values.yaml --wait
```

First, autoscaling. The servers were stopped for the database swap, and with autoscaling enabled the usual `helm upgrade` leaves them stopped. Starting them takes the two steps for autoscaled servers.

Second, a misleading failure. The command can fail even though the servers are ready. In that case, check the environment key used by the dispatcher, the component that manages sandboxes. That key might be newer than the backup, and a restore removes keys created after the backup.